`flash.py`, the Flash stage of the m5-onboard skill in Anthropic's cwc-makers plugin, writes the firmware image to an M5Stack board with this command:

```
esptool write_flash 0x0 <image>
```

It uses 460800 baud on boards with a USB-UART bridge and 115200 baud with `--no-stub` on native-USB ESP32-S3 boards, and never 921600 on either. The skill says the CH9102 bridge loses sync on `erase_flash` at 921600. It also says native USB's stub-baud-bump path produces "Lost connection" mid-flash, so 115200 no-stub ends up faster end-to-end because it does not fail.